Disabled members get no execution time in your driver. A member is one operation of the beta browser toolset in Anthropic's Python and TypeScript SDKs, and you disable it through the driver's `configs` option by setting `enabled` to false. If Claude issues a call to such a member, the SDK itself refuses it, and the refusal comes before any of your code runs.